A host that's missing from a Claude Tag rule event in the Activity Feed wasn't necessarily removed from the domain entry, because a long list can be cut. The same goes for a missing port. `ccr_agent_proxy_rule_created` and `ccr_agent_proxy_rule_updated` signal the cut with two flags: `hosts_truncated` is `true` when `hosts` is incomplete, and `ports_truncated` is `true` when `ports` is incomplete. Check them before comparing lists across events. The Claude Tag API is in beta and open only to Claude Enterprise organizations.